**Q: Migration checklist time. We're moving a thinking-off service to Claude Sonnet 5.5. What changes in the request and in the prompt?**

In the request, switch to `between_tools`, which runs Claude Sonnet 5.5 without up-front thinking and is the lowest thinking setting the model has:

```json
{
  "thinking": {"type": "between_tools"}
}
```

Check your effort level too. `between_tools` is accepted only at `high` effort or below, and it returns a 400 error at `xhigh` or `max`.

In the prompt, delete any instruction that tells the model not to think. With `between_tools`, such instructions make Claude Sonnet 5.5 more likely to write internal XML tags in its visible output. One more caution applies: tool-free tasks that need a few steps of working out should use adaptive thinking instead.